100k characters, or about 25k tokens, was the threshold set on May 19, 2026 for large tool results. If an MCP tool or `agent_toolset` returned more than that, such as a very long log, the output went automatically into a sandbox file. The model saw a shortened preview and the path, and it could open the file for the complete text. This spill-to-file behavior was introduced in Claude Managed Agents.